Warnings about system tables scrolled past when a newsroom's developer ran the last database step of a swap on Kubernetes, and she stopped to ask whether the restore of self-hosted Claude Managed Agents had gone wrong.

Those warnings can be ignored. The step is `ANALYZE`, which rebuilds the statistics that PostgreSQL plans queries with, and it comes right after the restored database is renamed to the current database's name. On Kubernetes, connect to `<database>` as `<role>`, the names in the server's connection string, and run:

```sql
ANALYZE;
```

The newsroom's smaller Docker Compose deployment gets the equivalent command, run in the old Compose directory with the variables left for the container to set:

```bash
docker compose exec -T postgres sh -c 'psql -U "$POSTGRES_USER" -d "$POSTGRES_DB" -c ANALYZE'
```

In both setups the target is the renamed, restored database, whereas the rename itself ran on a connection to `postgres`.